# Annotated walkthrough: a small console session with `ClaudeSDKClient`

This Python Agent SDK program manages its Claude Code connection by hand and inspects the session along the way.

```python
import asyncio
from claude_agent_sdk import ClaudeSDKClient


async def main():
    client = ClaudeSDKClient()
    await client.connect()
    try:
        print(await client.get_server_info())

        await client.set_permission_mode("acceptEdits")
        await client.query("Create a Python web server")
        async for message in client.receive_response():
            print(message)

        print(await client.get_context_usage())
    finally:
        await client.disconnect()


asyncio.run(main())
```

`connect()` runs with no argument here, though it also accepts a first prompt or a message stream. Its counterpart, `disconnect()`, sits in `finally` so that the connection always closes.

The first print shows initialization info from `get_server_info()`, such as the commands and output styles on offer. The value is a dict or `None`.

Next, `set_permission_mode()` alters the permission mode for this session. A sibling method, `set_model()`, does the same for the model, and passing `None` to it restores Claude Code's default. A session in `auto` mode drops to `default` mode when the newly chosen model does not support auto mode.

`query()` then sends a request in streaming mode. Its prompt may be a string or an async iterable of dicts, and its `session_id` defaults to `"default"`. The loop ends by itself because `receive_response()` stops after yielding a `ResultMessage`, whereas `receive_messages()` delivers all messages from Claude.

The last print is a `ContextUsageResponse`: context window usage split by category, skill and tool, including what `/context` shows interactively. Producing it costs several token-counting API requests that the message loop never sees.

If the program started a background task, `await client.stop_task(task_id)` would end it, and a `TaskNotificationMessage` with status `"stopped"` would follow in the message stream.